Spend on Claude in Slack has grown at Femi's company, and as workspace admin he wants to know whether people are asking more or whether unattended activity is the cause. Claude Tag is the name for Claude in Slack, and the Claude API's beta Get Cost By Dimension endpoint splits its spend by category:

```http
GET /v1/organizations/analytics/cost?starting_at=2026-09-01T00:00:00Z&group_by[]=claude_tag_category
anthropic-beta: analytics-usage-cost-2026-08-24
```

The values of `claude_tag_category` are:

- `engaged`: a person addressed Claude in a channel or thread
- `proactive`: Claude responded without being addressed
- `scheduled`: a scheduled routine ran
- `monitoring`: Claude was watching a channel it was asked to monitor
- `dm`: direct messages with Claude

The field is populated only when it is in `group_by[]`, and it is null for usage that is not Claude Tag. New categories may be added over time, so Femi's report should accept values beyond these five.